VoiceOver users of Claude Code in VS Code could have Claude's last reply cut off by the phrase "Ready for your input.", and the extension's new look said an agent's state two times. Claude Code 2.1.336 ended both problems. Anthropic's changelog groups the two fixes under improved screen reader support for the VS Code extension.